**Questions sales reps ask about call prep in Claude Cowork**

*What does the call prep workflow produce, and how long does it take?*
Claude Academy lists "Call prep" as a Sales use case for Claude Cowork at about 10 minutes. The result is a prep sheet that states where the deal is and what to ask on the upcoming call.

*Why name three Gong transcripts instead of one?*
The last three calls give Claude enough history to spot what the buyer keeps coming back to. Those recurring themes fill the part of the sheet about what the buyer cares about.

*Isn't the Salesforce stage enough to show deal status?*
The CRM stage field is only part of it. When the mutual action plan and your own notes sit in the working folder, the folder Claude reads from, status comes from the document you actually keep up to date.

*Can the draft follow my preferred format?*
Yes. Place an example you like in the working folder, and Claude matches its structure and voice. Adding "flag anything you're not confident about" to the prompt also tells you where to start your review.

*What if I want intel on a company or person?*
The Sales plugin has a separate skill, `/account-research`, which researches a company or person and returns actionable sales intel.

*Can my teammates use my version of the call prep skill?*
They can once you share it. A customized `/call-prep` skill from the Sales plugin holds your discovery framework, objection playbook and sheet format, so every rep gets the same prep and managers can read any sheet the same way.